**Ten retries sounds like a lot. That must buy the async tools sample several minutes of patience with an overloaded Claude API, right?**

Usually it buys less than one minute. The sample Python async tool loop for the Claude Messages API creates its client this way, raising the SDK's default of 2:

```python
client = anthropic.Anthropic(max_retries=10)
```

Those 10 retries of a failed request usually take under a minute. They take longer if the API says how long to wait. The setting is there so that a short API overload doesn't end the loop while a slow tool call is still running. If the last retry fails too, the loop ends and its `finally` block stops the running work.